The instruction "verify twice" added 48% to per-case cost in measured evals of Claude prompts, through duplicate lookups and re-deliberation. A second instruction, "be maximally thorough", added 39% by causing unneeded tool calls. Both are action-triggering instructions, lines that make the app do more work, and these are the expensive patterns in a prompt. Combined, the pair cost roughly twice as much as all other measured cost-adding patterns put together. The percentages come from representative benchmark evals and should be re-measured on your own eval.